The developer of a tabletop game-master bot wants the story so far summarized early and plans to have it happen at 30,000 tokens. Server-side compaction, where the Claude API summarizes a conversation itself, is the fitting feature, but that number is too low. The trigger threshold of the `compact_20260112` edit must be at least 50,000 tokens.

In the TypeScript SDK's tool runner for API version `2026-10-21`, the lowest permitted setting looks like this:

```typescript
const runner = client.beta.messages.toolRunner({
  // ...
  betas: ["compact-2026-01-12"],
  context_management: {
    edits: [{ type: "compact_20260112", trigger: { type: "input_tokens", value: 50_000 } }]
  }
});
```

The feature is a beta, enabled by `compact-2026-01-12`. Beyond the trigger, server-side compaction has other options, among them `pause_after_compaction` and custom `instructions`.